One bucket can serve both storage settings of an Enterprise Frontier Safeguards (beta) workspace on Claude Platform, under a condition that varies by provider. With Amazon S3, the condition is that the bucket can receive Transcripts and Safety Cases. With Google Cloud Storage, it is that the setting appears on the Data retention page. Once the condition is met, either at the first save or afterward, pick your **Sealed Safety Data storage** bucket under **Safety Case and Transcript storage**.